**Q: My friend got arrested and I mentioned it while using the cold-call prep skill in Anthropic's Law Student plugin. Where is it supposed to send people in that situation?**

To an actual lawyer. When cold-call-prep, from the anthropics/claude-for-legal repository, detects a real legal situation, it has Claude decline to give advice and name places to get it. The options in its script are legal aid, your school's clinic, a lawyer referral service, or, "if there's money," a private attorney. For the referral service, it lists your jurisdiction's bar association, law society or legal aid body.

A friend's arrest is one of the skill's own examples of a real matter, alongside a student's lease, parking ticket or family's business.